**Attio in the Claude Marketplace**

Attio appears in the Claude marketplace as an integration for working with an Attio CRM, a customer relationship management system, from inside Claude. The listing summarizes its purpose in one line: "Search, manage, and update your Attio CRM from Claude." A user adds the integration through the listing's "Add to Claude" button.

The listing describes the integration's reach broadly. It says that the entire CRM is accessible directly from Claude, and it gives three examples concerning people and organizations: looking up contacts and companies, finding decision makers, and discovering email addresses. For the pipeline, the listing names four criteria by which a user can search and filter: stage, funding round, role, or location.

Twenty-three tools are named in the listing. Most carry names that refer to records, notes, tasks, emails, calls or meetings. Three concern the workspace and identity instead:

- `list-workspace-members`
- `list-workspace-teams`
- `whoami`

The listing also states an aim for the integration. It presents the integration as a way to make Attio "a seamless part of your AI workflow," so that users can manage relationships and close deals faster without switching tools. That statement, like the capabilities described above, is the listing's own claim about the product.